A newly hired engineer at a fitness studio inherits the code for its live web classes. Before changing anything, he wants a map of how the video library's objects fit together and how far down they go.

The "Singleton Hierarchy: Navigation Guide" in the partner-built Zoom plugin for Claude describes the Zoom Video SDK for Web as a hierarchy 4 levels deep, numbered from zero:

- Level 0 is the global `ZoomVideo` module, which is the default export.
- Level 1 is `VideoClient`, the root singleton, returned by `ZoomVideo.createClient()`.
- Level 2 holds the media `Stream`, which the guide marks as the main interface, plus the feature clients such as `ChatClient` and `RecordingClient`.
- Level 3 is the `Participant` object, with fields such as `displayName` and `bVideoOn`.

With these four levels in mind, he can place each call in the inherited code on the tree.